Rohlik Group, the online grocer, saw changes in several workflows after deploying Duvo's Claude-based agents, according to Anthropic's case study. Promotional setup dropped 65-70%, and supplier onboarding chasing fell 50-70%. Supply chain planning moved product availability from 78% to 93% in two weeks. Inbound delivery confirmations jumped from 52% to 90%, covering every supplier daily.